**Surely the Claude Console keeps a history of IP allowlist edits by default?**

It doesn't. A Claude Console organization that hasn't set up the Compliance API has no record of who changed the list. After you set the Compliance API up, its Activity Feed logs every range that a request adds or removes, which lets you watch writes made with the Admin API's IP allowlist endpoints (beta, `admin-ip-allowlist-2026-10-22`).

Plan for one blind spot. The system that reads the Activity Feed can itself be blocked by an allowlist write, so the change you most want to see may cut off your monitor. Configure an alert that fires whenever that system receives a 403.